next-steps is a community plugin kept in the anthropics/claude-plugins-community repository on GitHub. After each turn of a session, it shows up to three suggested next prompts above the input box. A typical display looks like this:

```
next:
  1: run the tests you just wrote
  2: do the same for the settings page
  3: /code-review high
  0: dismiss
```

Three is the upper limit, so a turn can end with fewer suggestions. The numbered lines are the candidate prompts, and the last line closes the list.